**Did a "File not found" tab burn my one-time link?**

*I ran `ant beta:sessions connect` with `--web` for a Claude Managed Agents session. The browser opened on an error page. Since the URL only works once, I suppose I have to start over.*

Not yet. The latest version of the `ant` CLI opens the session viewer through a file in your system's temporary directory, and that file redirects the browser to the URL. A browser without access to that directory shows an error such as "File not found" or `ERR_FILE_NOT_FOUND`. This failed attempt doesn't count as opening the URL. Copy the URL from your terminal and paste it into the address bar, on the same machine, within 2 minutes of its being printed. After that window, press Ctrl+C and rerun with `--no-browser`.